**Q: My server was down for a bit this morning and missed some Zoom webhooks. Will Zoom send them again, and how long does it keep trying?**

According to the webhook server example in the partner-built Zoom plugin of the anthropics/knowledge-work-plugins repository, Zoom retries a failed webhook automatically 3 times, with exponential backoff, meaning that the waits grow longer. The first retry comes 5 minutes after the initial failure. The second follows 20 minutes after the first retry, and the third comes 60 minutes after the second. Each of the two later waits is counted from the retry before it, not from the original failure.